**Keeping a caller's response alive in anthropic-sdk-ruby**

So that unfamiliar data from the API does not destroy a response in progress, CLAUDE.md in anthropics/anthropic-sdk-ruby directs authors of hand-written code to process the parts they know and let everything else flow through. A fallback branch should do nothing, with one exception: a stream that is genuinely malformed. The guidance applies with particular force to three parts of the Ruby SDK where a raised exception ends the caller's response, namely middleware, the tool runner and `MessageStream`.